**Is the runner using the copy baked into the image?**

Priya maintains a large game-engine repository. She built a clone of it into her runner image so that sessions could skip the initial download, but she can't tell whether that copy gets used. Her runners belong to a Claude Code self-hosted environment (public beta on Team and Enterprise plans), which runs cloud sessions on machines inside her network.

The runner's debug log answers the question. She starts the runner with `--log-level debug`, starts a session on the repository, and looks for one of two lines:

- `Prefetched repo found at`, followed by the clone's path, means the pre-warmed clone is in use.
- `No prefetched repo, fresh init at` means the runner found no usable clone at the path in that line.

In the second case she checks that the clone sits at that path, is owned by the runner's user, and has a remote named `origin`.